Luis is building a meal planning feature for a sports coaching app with Claude on Amazon Bedrock. Each athlete supplies a height, weight, goal and dietary restrictions, and his template drops these values in between sentences of instruction. He wants Claude to see plainly that they are facts about the person the plan is for.

Grouping the fields inside XML tags does this. With one opening and one closing tag around the four lines, it is clear to Claude that the block holds external input about the athlete that should inform the meal plan. Here `prompt_inputs` holds the athlete's values:

```
<athlete_information>
- Height: {prompt_inputs["height"]}
- Weight: {prompt_inputs["weight"]}
- Goal: {prompt_inputs["goal"]}
- Dietary restrictions: {prompt_inputs["restrictions"]}
</athlete_information>
```